Some projects are developed quite differently from one branch to another, for instance on feature branches compared with release branches. Where those differences are significant, Anthropic suggests that teams consider varying the context they give Claude Code so that it matches the current focus of development. The means is branch-specific content in CLAUDE.md, the file loaded into new conversations, as described in Anthropic's guide "Scaling agentic coding across your organization."